Stale results after a workspace change have a specific cause in `ant`, the Claude API command-line tool. A token from an interactive sign-in lets the CLI see only the resources of the workspace it is scoped to, and editing a profile (a named sign-in) with `ant profile set workspace_id wrkspc_01... --profile other-ws` does not rebind that token. The profile therefore keeps seeing the old workspace. A new token for the recorded workspace comes from signing in again:

```bash
ant auth login --profile other-ws
```